After each auction closes, an antiques marketplace wants its lot-description agent to throw away the notes it kept. The developer put the cleanup in a sandbox script that deletes the memory store through the Claude API, using the marketplace's own key. He assumes that only borrowed keys cause trouble.

In Claude Managed Agents (beta), the Claude API rejects some calls from cloud sandboxes with `limited` networking whichever organization owns the key. Deleting a memory store is one of them. It fails with a key from the session's organization, meaning the organization that runs the session, and it fails with a key from another organization.

No choice of key rescues this call, so the deletion has to move out of the sandbox. He should move it before December 14, 2026, even if it succeeds today, since some errors arrive in stages.